A systems administrator at a university press, Henrik, fed a batch of session IDs to his removal job. Two came back with status `409` and the error code `remote_session_not_deletable`, and he worries that they were half removed.

They weren't. On the Compliance API's session delete endpoint (in beta, for the Enterprise plan with the Compliance API enabled), that response means the API doesn't delete that session and left it as it was. One example is a session that isn't a Claude Tag session, meaning it isn't a record of Claude's work in Slack, so Henrik checks where each ID came from. If a session was still starting when he sent the request, he tries again later. An organization that has HIPAA readiness enabled should use a Compliance Access Key that's restricted to that organization.